**Why does the key policy in the EFS storage template mention Amazon S3? I was going to write a simpler policy on a multi-region key in our security account.**

Both plans need changing. When you build customer-owned storage for Enterprise Frontier Safeguards (EFS, in beta) with your own tooling, the KMS key must be single-region and symmetric, with rotation on, and it belongs in the same AWS account and region as the bucket.

Copy the key policy from the CloudFormation template. It does two jobs: it lets your account administer the key, and it lets Amazon S3 call `kms:GenerateDataKey` for this account and this bucket. That second permission is what allows S3 Inventory to deliver its daily reports.